**Troubleshooting: answers stop mid-sentence after tightening `max_tokens`**

**What happens.** A coding agent on the Claude API runs Claude Opus 5.5 with thinking, the reasoning Claude does before it answers. To save money, the team reduced `max_tokens`. Now some replies end partway through.

**Cause.** `max_tokens` is one hard limit shared by thinking and text. When the reasoning uses most of the allowance, too little remains for the reply, and the answer is cut off. The tokens spent on reasoning are still charged: thinking has no price of its own and is billed at the output token rate, visible or not.

**A second surprise.** The limit didn't bound the whole job either. An agent's tool loop is a series of requests, and every one of them has its own `max_tokens`. The parameter caps a request, not the loop.

**Fix.**

1. Raise `max_tokens` until it leaves room for the thinking and a complete answer.
2. To reduce the reasoning itself, lower the effort level. With less effort, Claude Opus 5.5 thinks less often and for less time.
3. Test the lower level on your own prompts before you adopt it, because difficult tasks can lose quality.
4. To pace the job from start to finish, add a task budget, which tells Claude how many tokens the agent loop has.

**Caution.** A task budget is a target, not a cap. Keep `max_tokens` in place as the enforced limit on each request, set high enough that answers finish.